**The deadline report in the ip-legal portfolio skill**

The ip-legal plugin in Anthropic's claude-for-legal GitHub repository includes a portfolio skill that tracks intellectual property assets in a register file, `portfolio.yaml`. Mode 2 of the skill produces a deadline report:

```
/ip-legal:portfolio --report [--days 30|60|90|180]
```

Without `--days`, the report looks 90 days ahead. The register stores computed deadlines, but the skill tells Claude not to rely on stored dates alone. It must refresh the computed deadlines for every asset before producing the report.

Assets are sorted into five sections: 🔴 lapsed / in grace, ⏰ due within N days, 🟡 upcoming (beyond 30 days but within N days), 🌐 agent-managed, and ❓ unknown. A summary follows, giving the total assets tracked, the number of deadlines in the window, and the date of the last audit.

The last two sections send the reader outside the register. An agent-managed asset appears with the name of its local agent and an instruction to confirm directly with that agent. If no agent is recorded, the entry says to add one with `--update`. An unknown asset appears with the missing field that prevents a deadline from being computed, along with a direction to confirm with the IP management system, USPTO TSDR or the relevant registry before relying on the report.

Fixed text frames the report at both ends. At the top goes the work-product header defined in the Outputs section of `~/.claude/plugins/config/claude-for-legal/ip-legal/CLAUDE.md`. The last line is the caveat: "Computed from portfolio register. Verify each deadline against the USPTO/WIPO/registry of record before filing or paying."